**`inferenceCustomHeaders` (Claude Desktop on 3P)**

`inferenceCustomHeaders` adds HTTP headers to every inference request that Claude Desktop on third-party (3P) sends. Typical contents are tenant routing values, org IDs and similar. The key is not specific to LLM gateways: it applies to all providers. When a header value has to differ by chat, task or Code session, such as a client's code, use a different mechanism and give a tag a `header`.